On a list of tuning ideas for a Claude-powered HVAC troubleshooting agent, a technician-turned-developer has eleven entries. Nine are one-line rephrasings of the prompt. One adds a rule about asking for the unit's age, and one rewrites the diagnostics section.

The example plan for eval hill-climbing, a loop that tests one change per round against a fixed eval, sorts such a list quickly. Rounds are spent only on changes large enough to show above the eval's noise floor, so a new rule or a rewritten section earns a round and a reworded line does not. That leaves two of his eleven entries. For the early rounds, the plan varies the lever itself, trying tool descriptions, the system prompt and `effort`, to learn where the headroom is.